`content_block_delta` is a streaming event in the Claude API that carries a delta, meaning an update to one content block of the response. The evaluation set of the Claude Cookbook's retrieval augmented generation guide (July 2, 2024) lists two types of delta that this event can contain: `text_delta` and `input_json_delta`. An `index` field identifies which content block a text delta applies to.